Consider a developer who leaves Claude to work on a web front end across many context windows and checks in only rarely. With feedback from a person no longer arriving continuously, Claude has to establish for itself that the work is correct, and that need grows as the autonomous run gets longer. For the user interface, three options help: a browser automation MCP server, the browser use tool, or the computer use tool.